`/claude-api latency-optimize` responds to a prompt caching complaint by reading the loop that calls the Claude API and reporting what is there. It answers two questions. Is a cache breakpoint set? Does any code edit, trim or reorder earlier messages, `system` or `tools` between one call and the next? The same reading applies when a developer suspects the code is changing earlier turns. If such a change exists, the workflow says where it happens. If none exists, it says so plainly.